**`disallowed_tools` in the Python Agent SDK**

`disallowed_tools` is the `ClaudeAgentOptions` field of the Claude Agent SDK for Python that lists tools to deny. It is a `list[str]` with the default `[]`, and entries come in two forms. A bare name such as `"Bash"` removes that tool from Claude's context. A scoped rule such as `"Bash(rm *)"` keeps the tool available and denies matching calls in every permission mode, `bypassPermissions` included. The scoped rule applies to the command as written.

```python
from claude_agent_sdk import ClaudeAgentOptions

options = ClaudeAgentOptions(disallowed_tools=["Bash"])
```